**Cutting off someone who can sign as your agents**

An outsider able to sign as any agent in self-hosted Claude Managed Agents calls for two actions. Right away, apply every leak rule from the issuer setup, counting authorization servers among the receivers. After that, ask every authorization server to revoke the tokens of your agents, knowing those tokens may remain usable until they expire. This is the response to a leaked signing key for workload authorization grants, a beta feature.